A user asks whether one particular speed-up would fit their Claude application and what could go wrong with it. Answering takes four pieces: a description of the change, the conditions where it suits, its risks, and the docs page to fetch for current availability and parameters. The claude-api skill's `latency-optimize` workflow calls such a change a lever and keeps all four pieces together under a heading per lever, in `shared/latency-optimization/levers.md`.